**I've been digging for the state file that records which matter is currently active in the claude-for-legal product-legal plugin. There must be one somewhere?**

There isn't a separate state file. The single source of truth is the `Active matter:` line under `## Matter workspaces` in the practice-level CLAUDE.md, found at `~/.claude/plugins/config/claude-for-legal/product-legal/CLAUDE.md`. A matter here is one client's or engagement's workspace. Running `/product-legal:matter-workspace switch <slug>` changes the active matter by editing that line. Running `/product-legal:matter-workspace none` detaches you from any matter by setting the same `Active matter:` line to this value:

```
none — practice-level context only
```